**So when the trivago MCP server answers a search, each hotel comes with prices from more than one booking site, correct?**

Correct, the prices come from multiple booking sites. The trivago MCP server, which is described in the Trivago listing of the Claude marketplace, takes the details that a user provides, such as travel dates and location, and returns hotel options tailored to those details. Prices are only part of the response. The results also carry photos, key details about the accommodation, and links that the user can follow to learn more.